**Telling people something at the moment they sign in**

Tomás runs IT for an architecture practice whose staff reach Claude Code through a Claude apps gateway, the sign-in and access service he operates. New users keep asking which account to use and where to get help. His welcome email goes unread, and he would rather put two sentences in front of people while they are signing in.

The gateway's `login_notice` setting does that. Claude Code 2.1.319 (November 6, 2026) added it to the Claude apps gateway as an optional setting. The operator writes the message, and it appears in two places: on the gateway's browser verification page and on Claude Code's sign-in screen.

Tomás sets `login_notice` on the gateway with his own wording, and users meet it both in the browser and in Claude Code.